**Which tools does the Checkatrade plugin expose to Claude?**

The Checkatrade plugin for Claude lists two tools: `findTradespeopleV1` and `bookExpressJobV1`. Their names echo the two things the plugin's listing says it does. One is finding local UK tradespeople from a valid UK postcode and a plain-English job description, with ranked results that show star ratings, review counts and contact numbers. The other is booking a fixed-price Checkatrade Express job, which is available for common, straightforward work such as boiler servicing and repair or basic plumbing. Both tool names end in `V1`.